**Azure-hosted Foundry, hand-written refusal retries. Is the cache discount Opus-only, or does Sonnet get it too?**

Both families are covered, with two models each. On Microsoft Foundry (hosted on Azure), fallback credit is listed for Claude Opus 5.5, Claude Opus 5, Claude Sonnet 5.6 and Claude Sonnet 5.5.

The feature is in beta and works through the Messages API. A refusal returns a token, and a retry on another model that sends it pays the cache read price for the part that the first model read from its cache. Send the `fallback-credit-2026-07-01` beta on the first request and the retry, and put the refusal's `fallback_credit_token` on the retry. Managed Agents doesn't offer fallback credit.